# Design note: tracking self-managed GitLab configurations from compliance activities

Organization admins can create a self-managed GitLab configuration for syncing plugin marketplaces. This note describes how an internal inventory can follow those configurations using the Claude Compliance API feed, `GET /v1/compliance/activities`.

**Key.** All three GitLab configuration activities carry a required `gitlab_configuration_id`, so the inventory uses it as the row key. The descriptive fields are optional and nullable, which rules them out as keys.

**Insert.** `gitlab_configuration_created` (`GitlabConfigurationCreated`) means an admin created a configuration. Copy `display_name`, `hostname` (the GitLab instance's hostname) and `port` when they are present.

**Remove.** `gitlab_configuration_deleted` (`GitlabConfigurationDeleted`) means an admin deleted one. It offers the same optional `display_name`, `hostname` and `port` alongside the ID.

**Patch.** `gitlab_configuration_updated` (`GitlabConfigurationUpdated`) means an admin changed a configuration. Previous and new values are recorded only for the settings that changed in that update:

- `previous_display_name` and `display_name`
- `previous_is_active` and `is_active`
- `previous_port` and `port`

The inventory therefore applies an update as a partial patch and leaves other columns alone. Overwriting the whole row from an update activity would erase settings that did not change.

**Hostname.** The update activity may include `hostname`, but the hostname is immutable and appears for context only. Its presence does not signal a change.

**Secrets.** Secret credentials are never recorded, only whether they were replaced. The optional boolean `access_token_updated` reports that the access token was replaced in the update, and the activity also has an optional boolean `custom_ca_certificate_updated`. The inventory can note that a replacement happened but has no token value to store.